**Q: My information is spread over a CRM, a dashboard and an obscure internal tool, all open in browser tabs. Which Claude product can pull from them?**

Try Claude in Chrome, the extension that puts Claude in a Google Chrome sidebar. It maintains context as you move between tabs and tasks, so it carries what you were working on in the CRM over to the dashboard. That continuity is what makes it a strong choice for gathering context from niche internal tools, CRMs and dashboards like yours. The extension can both observe what you are working on and take actions directly within the browser.